**Restoring a removed plugin: prerequisites in the Claude Tag API**

Restoring a removed plugin to a Bundle has two prerequisites in the Claude Tag API, a beta for Claude Enterprise organizations only. Your organization must have no restriction on changes, and the plugin must still meet every condition for adding plugins. Meeting them may require clearing the plugin's `not_available` settings or group settings, which can make it available to more members. Write those settings down before clearing them, and restore them after the plugin is back in every Bundle.